A product designer at a logistics company is bothered that the team's dashboards look nothing like the company's other materials. The warehouse supervisors have their own complaints: pages are slow to open, and different dashboards need updating on different schedules.

Claude Data, which Anthropic previously called Claude Dashboards, addresses all three points. Dashboards can follow an organization's design system, which answers the designer's concern about matching the company's look. Caching makes dashboards load faster. Users can also set a refresh cadence, meaning how often the data updates, for each dashboard individually. The supervisors could give a shipments dashboard one cadence and a monthly costs dashboard another. Anthropic's Claude changelog listed design systems and caching among the additions when Claude Data became generally available.